In Claude Desktop on third-party (3P), a memory note can go unsaved because a model couldn't check it. This happens in version 20.12914.0 or later, and it is tied to the setting that enables scans of user-added skills and plugins for malicious content. Administrators who see this behavior will find `skillScanningEnabled` set to `true`.